# Admin permissions in Claude Enterprise custom roles

On Claude Enterprise plans, a custom role is a set of permissions that an organization assigns to groups of members. Besides capabilities and connectors, a custom role can carry admin permissions. These open specific administrative areas, such as billing or privacy, to a member without making that person an Owner. They are configured on the Permissions tab of the role editor.

Admin permissions take effect only for members whose role is set to "Custom." Anyone holding the User, Admin, Owner, or Primary Owner role keeps the access that role grants.

## The three levels

Each permission area is set to one level:

- **No access** hides the area from the member's organization settings.
- **Can view** gives read-only access, except for Analytics.
- **Can manage** gives full read and write access, and it includes view access.

A level applies to the whole area. You grant all of View or all of Manage, and you cannot grant or restrict a single page or setting.

A member with "Can view" sees the same pages and settings as a member who manages the area, but every control is disabled or shown as read-only. The level suits compliance reviewers, finance auditors, security teams, and anyone else who needs to see the configuration without changing it.

## Two areas that break the pattern

Analytics covers usage analytics, Claude Code analytics, feature adoption metrics, and surveys. It has no "Can manage" level, and its "Can view" level is not read-only. Where surveys are available, the member can create, close, and delete them and export responses with each respondent's email. Where smart reports are turned on, the member can create, share, and delete them.

Directory management lacks the View level instead. Its Manage level lets a member submit and manage directory listings and view observability for listings the organization has published.